Five pieces of information about a User of an Anthropic organization can be read in Terraform: the join time, the email, the ID, the name and the organization role. They arrive as the String attributes `added_at`, `email`, `id`, `name` and `role`, each of them read-only. The data source that provides them is `anthropic_organization_user`, from the Anthropic Terraform provider (`anthropics/anthropic`, public beta).

```hcl
output "user_email" {
  value = data.anthropic_organization_user.example.email
}
```